Once a field technician scans an elevator's serial plate, a maintenance assistant on Claude Fable 5.2 should gain that manufacturer's diagnostic functions. The backend rewrites `tools` at that moment and gets a 400 error. The cause is the prefix check, which fails when `system`, `tools`, or an earlier message has changed before a thinking block.

Mid-conversation tool changes (beta) solve this. The backend leaves `tools` alone and adds or removes tools in a `role: "system"` message, which helps keep the history append-only, as the check requires.

Two beta headers exist:

- `inline-tools-2026-09-15` is the one to send on the Claude API, Claude Platform on AWS, Claude Models on Google Cloud (Anthropic managed), and Microsoft Foundry.
- `mid-conversation-tool-changes-2026-07-01` works for changes that name a tool by reference, on the platforms that support it.